Organization discovery is a Claude Console feature that lets a person find and join their company's existing Console organization. It comes into play when the person starts the sign-up flow with a business email address. Rather than creating a personal account, they can request to join the organization or be added automatically, depending on how the organization is configured. The feature covers organization accounts only, an Admin has to enable it first, and it is unavailable to organizations that have single sign-on (SSO) enabled.